Sell-side and buy-side firms, market venues and brokers are the clients of a custom software builder in the Claude Marketplace's service partner directory. The work runs from electronic and hybrid trading platforms to legacy system modernization and migration, all within capital markets and financial services. The firm doing it is 28Stone Consulting, established in 2011 and listed at the Select tier.